A team making a pull request review service wants Claude Fable 5.1 to flag injection flaws and unsafe input handling in customers' repositories. Having seen harmless requests blocked on Claude Fable 5, they wonder whether security review is allowed at all.

It is: finding vulnerabilities in source code is permitted on Claude Fable 5.1. The model runs safety classifiers, and these produce fewer false positives (benign requests blocked by mistake) than Claude Fable 5's did at launch.

Fewer does not mean none, so the service should check each response for a block. A blocked request returns `stop_reason: "refusal"`, which the team can test for before posting anything as a review comment.

Three situations raise the chance of a false positive on Claude Fable 5.1: asking whether a program compiles without errors, working in a lesser-known programming language without context about it, and tools that return base64-encoded data into the model's context.